# Worked example: reporting Claude Code usage under a claude.ai Project

Priya's company has a Claude Enterprise plan and is eligible for Project tags, the two organizational requirements for reporting usage by Project. She wants the company's usage reports to group her Claude Code usage under her team's claude.ai Project. The setting for this is `attributionProject`, available from Claude Code v2.1.305.

She opens the Project and reads its address: `https://claude.ai/project/4b1d7e2a-9c3f-4e8a-b6d1-2f5a7c9e0b13`. The part after `/project/` is a UUID, so that UUID is the value. Had the address carried an ID beginning with `chan_` in that position, she would have copied the ID up to any question mark, and she would have needed v2.1.318 or later.

The key is accepted in user, project, local and managed settings files. Priya wants a default for her own sessions, so she edits her user file, `~/.claude/settings.json`:

```json
{
  "attributionProject": "4b1d7e2a-9c3f-4e8a-b6d1-2f5a7c9e0b13"
}
```

Her next interactive session prints a line that names the Project and the file that supplied it:

```text
This session names claude.ai Project 4b1d7e2a-9c3f-4e8a-b6d1-2f5a7c9e0b13 for usage reports (~/.claude/settings.json)
```

Since the line shows a UUID, she compares it with the address of a Project she can open, and the two match. Her `claude -p` and SDK runs print no such line.

Before this edit the key was unset. Her usage would have landed under a Project only if something else named one, such as an organization default from `attributionProjectPolicy`.